**Q: My plan is to use Claude for the whole RAG stack, so I'll just ask it to embed my chunks too. Which Claude call returns the vectors?**

That part of the plan has to change, because Claude can't generate embeddings directly. An embedding is a list of numbers that represents the meaning of a text, and producing one takes a separate, specialized embedding model. In a RAG (retrieval-augmented generation) system built with Claude, the embedding model supports semantic search, which finds the chunks relevant to the user's question, and those chunks go into Claude's prompt with the question. For Google Cloud's Vertex AI, the Claude Academy course fills this role with `text-embedding-005`, called from Python through the Google GenAI SDK.